**What the number 1568 means for images sent to Claude**

The figure 1568 appears twice in the Claude API's image limits: once as the maximum long edge in pixels and once as the maximum number of visual tokens, the unit of image cost. A 1400x1400 image clears the first but costs 50 × 50 = 2500 tokens, so it fails the second and is downscaled. This pair of limits defines the standard tier. It covers all Claude models apart from Claude 4.7 and later, which use the high-resolution tier instead.